A public library's catalog tool uses Claude to tag new books, and its maintainer can't tell whether a tagging run sends any requests at all. He wants a visible trace without editing the code.

Logging is built into the Anthropic Python SDK, on top of Python's standard library `logging` module. The environment variable `ANTHROPIC_LOG` switches it on and accepts two levels:

- `info` logs a line for each request.
- `debug` also logs request bodies, which means the prompts appear in the output.

One line per request answers the maintainer's question, so `info` is enough:

```bash
export ANTHROPIC_LOG=info
```

If he later needs to see what each request contained, he can change the value to `debug`. Logs written at that level can include credentials, so he must keep them private.